Lucia teaches an evening valuation course and is preparing a comparison table for her students. Empty quarters clutter it with zeros, margins show anywhere from no decimals to four, and the ratios look like plain numbers.

The financial-model format rules in the `xlsx` skill, from the Excel demo in Anthropic's claude-agent-sdk-demos repository, cover all three. Zeros, including zero percentages, are displayed as "-" through number formatting. The skill's example format is:

```
$#,##0;($#,##0);-
```

Its last part is the dash shown for zero, and its middle part puts negatives in parentheses. Percentages default to the 0.0% format, which has one decimal. Valuation multiples such as EV/EBITDA and P/E are formatted as 0.0x. Because the dash comes from number formatting, it changes how a zero is displayed and is not typed into the cell.